**What an MCP server can't skip when exposing resources**

Directory traversal attacks are a risk wherever an MCP server delivers filesystem-like content through `file://` URIs, so path sanitization is obligatory there. Validation is required as well for every URI that identifies a resource, meaning a piece of data the server shares with clients as language model context. Binary content has to be encoded properly too. Version 2026-07-28 of the Model Context Protocol marks these three duties with MUST, which makes them its mandatory security considerations for resources.